**`ant auth login --scope org:admin`**

The command `ant auth login --scope org:admin` yields an OAuth access token with the `org:admin` scope. That is the credential that the Claude API's List Service Accounts endpoint, `GET /v1/organizations/service_accounts`, requires. A workload identity federation (WIF) rule is the other way to obtain a token with the same scope. Admin API keys cannot stand in for it, because the endpoint does not accept them.

```bash
ant auth login --scope org:admin
```